**Can I switch my identity provider to HTTPS today and update the self-hosted Claude Managed Agents server tomorrow, during the upgrade?**

That gap would lock out the provider's users. The `iss` claim in the provider's tokens, which names the issuer, has to match the `issuer_url` in the server's settings. For as long as the two differ, the server refuses every token from that provider.

Change the provider's `iss` claim and the running release's `issuer_url` at the same time. Afterward, put the same `issuer_url` in the new release's settings. This sequence is part of upgrading from 0.17.0 or earlier with an `http://` issuer, which the new release won't start with (the quickstart's mock sign-in provider is exempt).